**Q: Our nightly job tags product reviews with Claude, one call at a time, and the bill keeps climbing. Is there a cheaper way if we can live with a delay?**

Move that job to the Message Batches API. It accepts ordinary Claude Messages API requests and processes them asynchronously, meaning you submit the work now and collect the answers later. All token usage in a batch is charged at 50% of standard prices.

You pay for the discount in waiting time. Most batches complete within 1 hour, but the maximum is 24 hours, so plan the job around the longer figure. Overnight review tagging fits that model well. A chat window, where a person is waiting for the reply, does not, because a batch gives no immediate answer.